A scientist may treat a project choice as unchangeable because of personal expertise or passion, because of lab resources or capabilities, because an advisor requires it, because it seems the "best" solution, or through historical accident, having simply started that way. These five reasons are the options given for explaining each fixed parameter during the Parameter Inventory phase of the Parameter Fixation Strategy, found in the scientific-problem-selection skill of Anthropic's Bio-Research plugin.